**Optimistic concurrency with `content_sha256`**

A `content_sha256` precondition protects memory updates in Claude Managed Agents memory stores (beta) from overwriting a concurrent write. The caller sends the content hash from the memory it read, and the update applies only if the stored hash still equals that value. This is optimistic concurrency: the conflict is checked when the write arrives. A mismatch means the content changed after it was read, so re-read the memory and retry against the fresh state. In the Python SDK the argument to `memories.update()` looks like this, where `mem` is the memory that was read:

```python
precondition={"type": "content_sha256", "content_sha256": mem.content_sha256}
```